**Which file does what in `videosdk-linux-gtk-quickstart`?**

The Zoom plugin in Anthropic's knowledge-work-plugins repository describes `videosdk-linux-gtk-quickstart` as a GTK project for the Zoom Video SDK whose build output is a binary called `SkeletonDemo`. Its work is divided as follows:

- `zoom_v-sdk_linux_bot.cpp` holds the main entry point and the GTK user interface.
- `VideoRenderer.h/cpp` draws video with SDL2.
- `VideoDisplayBridge.h/cpp` bridges the SDK and the renderer.
- `PreviewVideoHandler.h/cpp` handles the user's own video.
- `RemoteVideoRawDataHandler.h/cpp` handles remote video.

These files sit under `src/` together with `CMakeLists.txt`, `config.json` and the `bin/` directory that contains `SkeletonDemo`.